**Cookie import in the built-in browser: supported browsers**

Cookie import lets Claude Desktop's built-in browser start with sites you already use. The browsers you can import from depend on the platform:

- **macOS and Linux (beta)**: Chrome, Edge, Brave, Chromium, or Firefox
- **Windows**: Firefox

Import isn't available from Safari. On Team and Enterprise plans, an owner can turn off cookie import. You won't see the option then, but you can still sign in to sites directly.